Whether the grader completes its review of one iteration or the session gets interrupted with an outcome still active, a Claude Managed Agents (beta) client receives the same event type. From it the client reads `result` for the verdict and `explanation` for the grader's text, for example "All 12 criteria met: revenue projections use 5 years of historical data, WACC assumptions are stated, sensitivity table is included...". Token counts sit in `usage` as `input_tokens`, `output_tokens`, `cache_creation_input_tokens` and `cache_read_input_tokens`. This event is `span.outcome_evaluation_end`.